**A colleague says any paid claude.ai organization can flip on MCP tunnels in its settings. True?**

That's wrong on both counts. MCP tunnels in claude.ai, which let members use a private Model Context Protocol (MCP) server as a custom connector, exist only on the Claude Enterprise plan. Even on that plan, nobody in your organization can turn them on. Anthropic enables them per organization, and the only way to get access is to ask your Anthropic account team, including your organization ID from **Organization settings > Organization and access**. Some compliance configurations, such as the HIPAA configuration, rule tunnels out. Once access is granted, members with the Owner or Primary Owner role see **Tunnels** in **Organization settings**. Organizations in the claude.ai research preview already have that page but must still request access before upgrading.